On Node.js 22 or 24, a proxy set up for the Anthropic TypeScript SDK (`@anthropic-ai/sdk`) with `undici` 8 won't work, because that version's `ProxyAgent` is incompatible with the built-in `fetch`, and the SDK relies on the built-in `fetch`. The version to use is 7, installed with `npm install undici@7`. Create an `undici.ProxyAgent` for the proxy address and pass it as `fetchOptions.dispatcher`.

```typescript
import * as undici from "undici";

const client = new Anthropic({
  fetchOptions: { dispatcher: new undici.ProxyAgent("http://localhost:8888") }
});
```